Clicking **Add key** in the Claude Console starts the registration of a customer-managed encryption key (CMEK) on Claude Platform on AWS. You enter a **Display name**, then fill in **KMS key ARN** by selecting your AWS KMS key from the list. A key that isn't listed can still be added: click **Enter ARN manually** and paste its ARN. Alias ARNs and multi-Region keys are rejected. Finish by clicking **Add**.